The developer of a spreadsheet-auditing agent is switching it to a new Claude model and plans to omit any setting for how hard the model works. The assumption is that the level will match what the same model does by default on the Messages API.

That assumption is unsafe on Claude Managed Agents (beta). The `effort` setting inside the agent's `model` field sets the model's effort level. When an update to a new model leaves `effort` out, a default level for the new model applies, provided that model takes an effort level. This default might differ from the model's Messages API default.

The better course is to choose the level again, beginning with the new model's recommended level, and to send it explicitly. This Python SDK example, where `agent` is the retrieved agent, happens to send `"medium"`:

```python
client.beta.agents.update(
    agent.id,
    version=agent.version,
    model={"id": "claude-opus-5-6", "effort": "medium"},
)
```